Memory in the Claude app, the feature Anthropic introduced on September 11, 2025 for remembering projects and preferences, supports moving details in both directions. Users can bring their memory details over from a different AI tool. They can also export their memory from Claude, either to keep a backup or to migrate it.